**Q: I administer developer tooling at my company. How do we push policy to everyone's Claude Code, and does it cover cloud sessions too?**

Use managed settings, the scope meant for security policy and compliance requirements. They can be delivered in three ways: a `managed-settings.json` file, an MDM policy, or server-managed settings from the claude.ai console.

Managed settings apply to every project on every machine that your organization deploys them to, or that a user signs in to with the organization account.

Cloud sessions need more care. A Claude Code cloud session runs on a different machine, and only server-managed settings reach it. A `managed-settings.json` file or an MDM policy does not apply there, so policy for cloud sessions has to come from the claude.ai console.